Availability of the trusted organizations list in Claude Managed Agents (beta) depends on the session's organization, the one that runs the session. The list, which lets another organization's credentials work in your sandboxes, isn't offered when that organization:

- has HIPAA readiness turned on
- is on Claude Platform on AWS
- is on Claude Models on Google Cloud (Anthropic managed)
- belongs to a K-12 school or district

Any one of these is enough, and the calls have to be moved out of the sandbox instead.